**Go SDK: my compaction block's `Content` is an empty string. Why did the API pause with nothing in it?**

A pause doesn't depend on a summary existing. With `pause_after_compaction` enabled on the `compact_20260112` edit (Claude Messages API threshold compaction, beta header `compact-2026-01-12`), the API pauses even when it writes no summary. The `compaction` block's `content` is `null` in that situation, and each SDK represents it its own way:

- Go: `""` (the field is `Content`, as in C#)
- Python: `None`
- Ruby: `nil`
- Java: `Optional.empty()`

Check for that value before replacing any history. With no summary to stand in for the earlier conversation, keep the original messages when you continue. Review `MaxTokens` too: it caps the summary, and a low limit can leave it missing without an error.